`Anthropic()` creates the Python client in the Claude Cookbook guide "Text to SQL with Claude", published September 23, 2024. The class is imported from the `anthropic` package and called with no key argument, after the `ANTHROPIC_API_KEY` environment variable has been set. A constant named `MODEL_NAME` then records the model, `claude-sonnet-5-5`.

```python
import os
from anthropic import Anthropic

os.environ["ANTHROPIC_API_KEY"] = "YOUR_ANTHROPIC_API_KEY"

client = Anthropic()
MODEL_NAME = "claude-sonnet-5-5"
```